# Troubleshooting: a request to disable the Compliance API is rejected

**Symptom.** A call to the Claude API's beta Update Compliance Settings endpoint, `POST /v1/organizations/compliance_settings`, with the body below returns HTTP 400 instead of 200.

```json
{
  "state": {
    "type": "disabled"
  }
}
```

**Where to look.** Find `error.details.error_code` in the response body. This endpoint has two error codes of its own:

- `compliance_api_in_use`, returned with HTTP status 400
- `sandbox_egress_restricted`, returned with HTTP status 403

The general HTTP errors of the Claude API can also occur on this endpoint, so confirm the code instead of relying on the status alone.

**Cause of `compliance_api_in_use`.** The organization has a feature that requires the Compliance API. A `disabled` request that would turn the Compliance API off can be refused in that situation. The error message says which feature is involved, so read the message text as well as the code.

**How to tell that disabling worked.** A successful response includes `state`, the field that reflects whether the Compliance API is enabled. After an accepted `disabled` request, both the Compliance API and the capture of organization activity events are off.

**Related surprise: events from the disabled period appear later.** An organization that disables the Compliance API and later enables it again may find events in the Compliance API activity feed that date from the gap. That is expected for Access Transparency events. Their capture continues while the Compliance API is disabled, and the feed returns them once the API is enabled again.